**`plugin.json`: a basic Claude Code manifest**

`plugin.json` is the JSON manifest that tells Claude Code a plugin's name and describes the plugin. For a starter plugin it is saved as `my-first-plugin/.claude-plugin/plugin.json` and contains four fields, with `author` written as an object that has its own `name`:

```json
{
  "name": "my-first-plugin",
  "description": "A greeting plugin to learn the basics",
  "version": "1.0.0",
  "author": {
    "name": "Your Name"
  }
}
```